**Configuration review: Connection page for Claude Code in-app sign-in**

A reviewer went through draft Enterprise Admin Console setups for in-app sign-in, where Claude Code signs developers in to the organization's cloud provider. Bad values produce `one of these is missing, too long, or can't be used`. The text after the colon names the settings to correct on the **Connection** page, and Claude Code refuses each prompt until they are fixed.

**Draft 1, Google sign-in, secret left blank.** This matches the message naming `clientId, clientSecret, scopes`. Fill in both **Google OAuth client ID** and **Google OAuth client secret**, and check **Google OAuth scopes**.

**Draft 2, a 200-character client ID.** Claude Code 2.1.345 and later accepts client IDs up to 512 characters and scopes up to 512 characters each. Earlier versions stop at 128 characters for the client ID and 512 for the scopes in total, so this value is too long for them.

**Draft 3, Workforce Identity with only Authorization URL.** The relevant message names `audience, userProject, authFlow, oidc`. **Workforce Identity IdP (OIDC)** needs **Client ID** and either **Issuer URL** or **Authorization URL** together with **Token URL**, all beginning with `https://`. **Workforce Identity audience** must follow:

```
//iam.googleapis.com/locations/global/workforcePools/POOL/providers/PROVIDER
```

A filled-in **Workforce Identity billing project** has to be a Google Cloud project ID or project number.

**Draft 4, Entra ID with the `device-code` flow, tenant blank.** For `tenantId, clientId, authFlow`, fill in **Entra ID client ID** and **Entra ID tenant ID**, which is the app registration's **Directory (tenant) ID**. Check the registration too. This flow requires **Allow public client flows** set to **Yes** under **Authentication**, and without it developers see `Microsoft Entra ID refused the sign-in (AADSTS7000218)`.